**OAuth refresh token configuration at creation, in responses and in updates**

OAuth refresh token configuration for an MCP OAuth credential in a Managed Agents vault shows up in three situations in the beta Claude API, and each has its own type. A client creating a credential with refresh support supplies `BetaManagedAgentsMCPOAuthRefreshParams`. A client updating the refresh token configuration supplies `BetaManagedAgentsMCPOAuthRefreshUpdateParams`. When the configuration comes back in a credential response, its type is `BetaManagedAgentsMCPOAuthRefreshResponse`.